**When a Zoom command send counts as successful**

A send is treated as successful in the partner-built Zoom plugin's Linux example only if `sendCommand()` returns `ZoomVideoSDKErrors_Success`; any other code is printed and reported as `false`. Before that call, the `IZoomVideoSDKCmdChannel*` is fetched lazily, meaning on first use, from `IZoomVideoSDK::getCmdChannel()` and checked for null.

```cpp
if (!m_cmdChannel) {
    m_cmdChannel = m_sdk->getCmdChannel();
}

if (!m_cmdChannel) {
    return false;
}

ZoomVideoSDKErrors err = m_cmdChannel->sendCommand(user, command.c_str());
if (err == ZoomVideoSDKErrors_Success) {
    printf("[CMD] Sent to %s: %s\n", user->getUserName(), command.c_str());
    return true;
}
```

This excerpt is from `SendToUser` in the Zoom Video SDK `CommandHandler` class, in Anthropic's knowledge-work-plugins repository.